**Coexisting illnesses and ongoing drugs as grounds for exclusion**

Taking part in another trial, using chronic immunosuppressants (exceptions are noted) or taking a medication on the protocol's prohibited list can each keep a person out of a study. So can certain other conditions: coagulopathy or bleeding disorders, autoimmune disease that is active and needs treatment, psychiatric illness that undermines consent or compliance, seizures or a recent stroke, and severe lung disease. Claude writes these as the Concurrent Medications and Other Comorbidities exclusions set out by the clinical-trial-protocol skill in Anthropic's GitHub repository anthropics/healthcare.